**Can I pause a vault secret by switching off both header and body, or by sending null?**

Neither works. In Claude Managed Agents (beta), an `environment_variable` credential must keep at least one entry of `injection_location` enabled, meaning `header`, `body`, or both. A create or update that would leave both disabled is rejected with a 400 error.

An explicit `null` fails too, whether you pass it for the whole `injection_location` object or for just one of its fields. That 400 carries the message "omit the field instead", so leave out whatever you don't intend to set. If your client serializes unset values as `null`, drop them before sending. To check the outcome of a successful call, read the response, which always includes both `header` and `body` with their resolved values.